**Converting Zoom raw video to RGB on Linux: which library to install**

Most UI frameworks expect RGB or RGBA pixels, while the Zoom Video SDK on Linux delivers raw video as YUV420 frames with separate Y, U and V planes. For an optimized conversion between the two, the Zoom plugin's guide `raw-data-vs-canvas.md` (in Anthropic's knowledge-work-plugins repository on GitHub) marks one approach as recommended: libyuv. A developer installs it with the command below and then includes `<libyuv/convert.h>` in the C++ file that does the conversion.

```bash
sudo apt install -y libyuv-dev
```